Verifying with citations is one of the basic strategies for reducing hallucinations, the factually incorrect or context-inconsistent text that Claude can sometimes produce. With this strategy, the prompt instructs Claude to cite quotes and sources for each claim it makes. The result is an auditable response, in which every claim comes with the material offered in its support.